**When to ask Claude a question in Slack instead of assigning a task**

If you can't name a check that passes, a result you would approve or a choice you would make, then nothing marks the work as finished. Sent to Claude in Slack as a task, a request like that yields an open-ended report, and its thread stays open with no one able to close it. Phrase it as a question instead. This is the Claude Tag case where no verifiable end condition exists.